`threaded`, the flag in hand-written Python code for message threads (beta, Claude Messages API), never returns to `True` once a conversation is found unable to use a thread. From then on each turn sends the system prompt and the entire conversation, with `history` as your transcript and `new_messages` as the current turn. The `thread` field and the `message-threads-2026-08-12` beta are both left out.

```python
reply = client.beta.messages.create(
    model="claude-opus-5-6", max_tokens=16000, cache_control={"type": "ephemeral"},
    system=SYSTEM,
    messages=history + new_messages,
)
```